The Anthropic account team has two jobs when a company brings zero data retention (ZDR) for its customers to a cloud platform. It might need to set up access ahead of time, so the company contacts it before accepting the Platform Zero Data Retention terms. It also confirms when ZDR is on for that platform. Until the confirmation arrives, the company neither relies on ZDR there nor moves eligible traffic over. Amazon Bedrock can add one more step after acceptance, since an opt-in at AWS might be required.